A secondhand marketplace flags counterfeit listings with a Claude API classifier. The dashboard shows one number, accuracy. The developer cannot tell from it whether the classifier misses fakes or wrongly flags honest sellers.

Anthropic's eval health checklist advises that when a classification-style eval contains both positives and negatives, precision, recall and specificity are preferred to accuracy alone. In this product a positive is a counterfeit listing and a negative is a genuine one, so the condition holds.

Precision is the share of flagged listings that really are counterfeit. Recall is the share of counterfeits that get flagged. Specificity is the share of genuine listings left unflagged. Reporting these three separates the two kinds of mistake that accuracy merges. The developer should also show the majority-class baseline, the score from always predicting the most common label, next to the model's results.